A recruiter spends her day in Chrome with a candidate-tracking site open and signed in. To get help from Claude Cowork, she has been copying text from the tab into a conversation and copying the results back.

Claude in Chrome removes the copying. Through this extension, Claude works inside her own Chrome browser, on the page she already has open, using the accounts she is already signed in to. Cowork's other web option, the built-in browser, is separate from her browser and doesn't see her logins unless she imports them.

The requirement is that her browser has the Claude in Chrome extension, either deployed or installed. On Team and Enterprise plans, the organization must also have it enabled in Organization settings > Claude in Chrome.